`organization_ids`, written `organization_ids[]` in curl, is the filter that matches the `organization_id` dimension in Claude's Usage and Cost Analytics API (beta). Both the filter and the dimension are reserved for a parent organization's key, and any other caller receives an error. The `rbac_group_id` dimension has its own condition: it returns an error when teams aren't available to the organization. These two differ from most inapplicable dimensions, which come back as `null` on every row.